**We moved from cloud to self-hosted Managed Agents environments. Two running sessions share a memory store, and session B doesn't see what session A just wrote. Bug?**

That delay is expected. Claude Managed Agents cloud sessions see one another's memory changes almost immediately. Self-hosted sessions sync on an interval instead: each session's SDK worker (`EnvironmentWorker`) keeps its own working copy and reconciles it after tool calls, at most once every 15 seconds by default. A's write reaches B only once both have synced, meaning A has uploaded the file and B has pulled it down. This typically takes well under a minute. A shorter sync interval (minimum 5 seconds) narrows the stale window but produces more memory store requests.